**Frameworks in build-mcp-server**

The `build-mcp-server` skill of the MCP Server Dev plugin, listed in the Claude plugin marketplace, picks a framework for the MCP (Model Context Protocol) server that it is helping to build. It chooses between two: the TypeScript SDK, or FastMCP for Python. The framework choice comes after the tool-design pattern has been selected and before the skill scaffolds the project.